A contractor starts next week on a museum's audio-guide script generator, and she wants to send the museum's IT administrator one message listing everything she needs in order to call Claude from their Azure environment.

For Claude in Microsoft Foundry, the list has three required items:

1. An active Azure subscription.
2. Access to the Foundry portal at https://ai.azure.com/.
3. An Azure role-based access control (RBAC) role, such as **Foundry User** or **Cognitive Services User**, for the Foundry resource.

The Foundry resource is the level that holds security and billing configuration, and Claude deployments are created inside it. Her role has to apply to that resource. The Azure CLI is an optional extra, useful for getting Microsoft Entra ID tokens with `az account get-access-token`.